**Choosing which Claude model a Google managed count applies to**

A token count is made for a particular model, and at `aiplatform.googleapis.com` the URL does not say which one, because its model segment is occupied by `count-tokens:rawPredict`. The choice is expressed in the JSON payload instead:

```json
{
  "anthropic_version": "2026-10-21",
  "model": "claude-opus-5-5",
  "messages": [{"content": "Hello, world", "role": "user"}]
}
```

For Claude's Token Count API on Google Cloud (Google managed), the place to name `claude-opus-5-5` is the body field `model`.